**Building our quarterly cost runbook. Does prompt caching go under "emergency measures"?** *The idea is a list of switches we flip when Claude API spend spikes and flip back when it settles.*

Leave it off that list, because it should never be flipped back. Prompt caching belongs to the free wins, the group of Claude API levers that lower the bill without lowering output quality. It is applied among the first levers and stays on permanently. Since it costs no quality, a calmer month gives you nothing to recover by disabling it. Levers such as budgets, effort and model choice are different: they trade intelligence for savings and come last. Record caching in the runbook as part of the normal configuration.